**Landing page, press release and case study compared in the draft-content skill**

Anthropic's marketing plugin, kept in the anthropics/knowledge-work-plugins repository, has a draft-content skill that gives Claude a separate outline for each content type. Three of those outlines leave marked gaps for the user to fill.

| | Landing page copy | Press release | Case study |
|---|---|---|---|
| Top line | Headline and subheadline | Headline following press release conventions | Title emphasizing the result |
| Opening | Hero section copy | Dateline and location, then a lead paragraph | Customer overview (industry, size, challenge) |
| Placeholders | Social proof | Company boilerplate, media contact, quote guidance | Customer quote |
| Call to action (CTA) | Primary and secondary CTAs | None listed | One call to action |

The middle of each piece differs. Landing page copy presents 3-4 value propositions as benefit-driven bullets or sections, and it also includes FAQ section suggestions along with a suggested meta title and meta description. A press release puts who, what, when, where and why into its lead paragraph and follows standard press release formatting. A case study moves from a challenge section to a solution section describing what was implemented, and then to a results section with metrics.

Each outline treats supporting evidence in its own way. On a landing page, the social proof placeholder suggests where a testimonial or a stat should go. In a press release, supporting quotes are given as placeholder guidance. For a case study, the skill tells Claude to prompt the user for the data behind the results metrics and to leave a placeholder for the customer quote.